**The send-now key in Claude Code**

The send-now key is a keyboard shortcut that Claude Code added in version 2.1.275. It is bound to ctrl+enter, with ctrl+x ctrl+s as an alternative. Pressing it interrupts the current turn and sends all queued messages at once. Messages that have been sent or queued are displayed in gray until the model receives them.

```
ctrl+enter
ctrl+x ctrl+s
```